To watch requests while debugging a crossword-generator app, a developer runs a small logging proxy on his own machine. His terminal commands to the Claude API go straight past it, and he is about to edit his hosts file to force them through.

No such edit is needed with the Anthropic CLI, `ant`, because its API host can be overridden. He can set the `ANTHROPIC_BASE_URL` environment variable to the proxy's address, or pass the address on a command with the `--base-url` flag.

There is a version-dependent catch. From `ant` 2.17.0, a request made with `--profile <name>`, which picks a stored login profile, ignores `ANTHROPIC_BASE_URL`. If he exports the variable, adds `--profile` and then sees nothing in the proxy log, that rule is the cause. Choosing the profile through `ANTHROPIC_PROFILE` instead of the flag leaves `ANTHROPIC_BASE_URL` in effect.